A data-migration agent for a library's catalog system runs overnight, and it sometimes stops to ask before acting. To keep things moving, the developer wrote a loop that says yes to everything. Claude Managed Agents (beta header `managed-agents-2026-04-01`) calls for a different approach. A paused tool call, marked `"evaluated_permission": "ask"`, should be decided by a person or by the application's own rule, and the answer should be `deny` when the run is unattended. A client should never answer `allow` to every paused call.

For the overnight run, the loop POSTs this body to `https://api.anthropic.com/v1/sessions/$SESSION_ID/events`, with the paused event's `id` in `tool_use_id`:

```json
{"events": [{"type": "user.tool_confirmation", "tool_use_id": "sevt_abc123", "result": "deny"}]}
```

For daytime runs with a librarian present, the tool can show the paused call on screen and send that person's choice of `allow` or `deny`.